An Owner role or the Claude Ship Admin permission in a Claude organization is what allows a person to turn on PR Steward, and either one is enough. A team member who holds neither needs someone who does to complete the setup. PR Steward is the agent, in public beta for Team and Enterprise plans, that addresses review feedback and attempts to fix failing checks and merge conflicts on the team's GitHub pull requests.